Before a morning meeting, an associate covering large technology stocks is asked how two giants stack up on profitability over the past year. She has a Kepler account connected to Claude and wonders how to word the question so that it gets a useful answer.

The Claude marketplace listing for the Kepler plugin offers an example that matches her task closely: "compare AAPL and MSFT gross margins over the last 4 quarters." The sentence is plain English and contains three things: the tickers of two public companies, one metric and a time window. She can type it as written. According to the listing, Kepler answers questions like this one with verified figures drawn from SEC filings, earnings transcripts and market data, and each number is traced to its source document, page and line item.